**What exactly is the qss.md file in the Zoom plugin for Claude, and where does its content come from?**

It is an endpoint inventory for the Zoom QSS API. The file sits at `skills/rest-api/references/qss.md` inside the partner-built Zoom plugin, a Claude plugin for planning, building and debugging Zoom integrations, published in the GitHub repository anthropics/knowledge-work-plugins. The file describes itself as the authoritative endpoint inventory for QSS and says it mirrors the official Zoom API Hub OpenAPI document for that product area. The HTTP methods and paths it lists are generated from the `paths` object of that API Hub document.